How Anthropic's `ant` CLI was installed decides whether its upgrade to 2.0.0, and so to Claude API version `2026-10-21`, needs a new command. With Homebrew or a release download, the procedure is the same as before. With Go, the path needs `/v2` inserted ahead of `/cmd/ant`:

```bash
go install 'github.com/anthropics/anthropic-cli/v2/cmd/ant@latest'
```

Forgetting that segment is easy to miss. `go install 'github.com/anthropics/anthropic-cli/cmd/ant@latest'` raises neither an error nor a warning and leaves the machine with the latest v1 release.